Users who can't start sessions at launch, with scheduled tasks also idle, may be on a device that is holding out for a valid connection from the organization's bootstrap server (its hosted configuration endpoint). Claude Desktop does this from version 20.24353.0 when the connection most recently named by the server isn't the one configured locally. The situation arises on devices whose own configuration contains an inference provider connection as well as `bootstrapUrl`.